Never having interviewed a client, a new clinic student is nervous about his first one. The first practice exercise in the `ramp` skill of Anthropic's legal-clinic plugin (anthropics/claude-for-legal) lets him rehearse at low stakes, with a fake client and the real tools.

Claude presents a hypothetical suited to the clinic's practice area and plays the client. The student runs `/client-intake`, the client interview command, and conducts the interview. In the skill's housing-clinic example, Maria has received a 3-day notice to quit, is two months behind on rent after losing her job, and has had a broken heater since November. The student then reads the case summary to see which issues it spotted and whether it caught the habitability defense.

A debrief follows, covering what the intake caught, what the student should have probed deeper on, and what gets flagged for the professor.